Technology leaders and chief information officers who need strategy, governance and implementation of AI applied engineering in their teams are the audience named by Entelect, a Preferred firm on the Claude marketplace's Service partners page. In the same tier, the figures of 8,000+ employees, 30+ years, 25+ countries and 100+ major companies served are reported by CI&T, while a team of more than 5,000 belongs to the self-described global AI services firm Bounteous.